Three lessons on prompt caching (the feature itself, its rules, and its use in action) come after lessons on extended thinking, image support and citations in Claude Academy's "Claude on Google Cloud" course, which uses Vertex AI. A five-minute quiz follows, the sixth of the course's nine, to be taken with Claude Haiku 4.5 in mind. Together these form the module "Features of Claude".